Migrating an agent from Anthropic's cloud containers to your own changes more than the place where commands run. In Claude Managed Agents (beta), the way files and GitHub repositories are mounted into a session differs once the sandbox is self-hosted, and so does the behavior of memory stores, which persist memory across sessions. Before switching an application to an environment with `config: {type: "self_hosted"}`, review every place where it relies on `file`, `github_repository` or `memory_store` resources.